**Windows rollout options for a Claude Code Bash sandboxing policy**

The two Windows rollout options, "move developers to WSL2" and "skip Windows computers", are the choices an administrator has before deploying a Claude Code policy that requires Bash sandboxing. Moving developers means they install Claude Code in WSL2 and prepare that setup. Skipping Windows means delivering the policy through MDM or a `managed-settings.json` file to macOS and Linux computers only. With server-managed settings, choose WSL2, because those settings reach native Windows computers too.